**Why are our new-style projects missing from the project usage report?**

*We pull project usage from the Claude Enterprise Analytics API. I expected the endpoint we've always used to include projects from the new projects experience, but they never appear.*

That endpoint won't show them, because the classic project usage endpoint reports classic projects only. Daily usage for the new projects experience, which is in beta for Claude Enterprise organizations, has its own endpoint, added on November 30, 2026:

```
GET /v1/organizations/analytics/projects
```

If your organization has both kinds of project, keep calling the classic endpoint for the classic ones and add this call for the new ones.